**An ordinary click that arrives with no position**

Amara builds tools for a print shop and is writing the code that carries out mouse actions in the shop's order screen. She assumed that every plain click would say where to click, and she wonders what to do with one that does not.

The tool in question is `left_click`, part of the `computer` toolset in the Claude Messages API. Its input type is `ComputerLeftClickInput`, and it is defined for both cases. When `coordinate` is given, the tool clicks the left mouse button at that (x, y) pixel coordinate. When `coordinate` is omitted, it clicks at the current cursor position.

A missing `coordinate` is therefore valid, and her code should click wherever the pointer already is. She can recognise the call by its block, `ComputerLeftClickToolUseBlock`, which has `name: "left_click"` and `toolset_name: "computer"`.